**When a waiting turn gets terminated and loses its work**

A turn stuck on an MCP server's `elicitation/create` request, or on an approval requested by a non-MCP tool that is mid-run, can keep its session on a Claude Code self-hosted runner without being released. On v2.1.260 or later, such a session risks termination, which discards the running turn's work. The cutoff is the close of the grace window, 15 minutes by default, that begins once the session reaches `--kill-session-after-min`. This applies to self-hosted environments, a public beta on Team and Enterprise plans.